Field biologists use a wildlife-survey app that bundles a week of camera-trap material into requests to Claude. Its developer caps each bundle just under 32 MB and breaks bigger ones into several calls, and does the same when counting tokens beforehand. A typical week comes to about 90 MB, which means at least three calls of each kind.

That cap matches the old limit. On October 28, 2026, Anthropic raised the maximum request size from 32 MB to 128 MB, four times as much. The increase applied to both the Messages API and the Token Counting API, so a 90 MB request fits the size limit for counting and for sending.

The increase was announced for the first-party Claude API. If the app calls that API, the developer can lift the cap toward 128 MB and keep splitting only the bundles that exceed it.